An animation studio plans two timed agent jobs. One must read a GitHub repository of pipeline scripts. The other runs on the studio's own render machines and needs notes that it can draw on across runs.

With Claude Managed Agents scheduled deployments (beta header `managed-agents-2026-04-01`), the environment decides which resources can be attached. Both `file` and `github_repository` resources need a cloud environment, so the repository job has to target one.

The render-machine job targets a self-hosted environment, where a deployment can attach `memory_store` resources as long as the environment uses an SDK worker. The developer won't find that option in the Console, because its deployment form doesn't offer memory stores for self-hosted environments. They are attached through the API or the SDK instead. Files and repositories remain unavailable to this second job while it stays self-hosted.